The `<document>` tag wraps each document when a Claude prompt contains several. Inside it, `<source>` identifies the document and `<document_content>` holds its text, and other metadata can go in further subtags. The query follows the documents. This structure adds clarity for current Claude models, including Claude 4.6 and later models and Claude Haiku 4.5. The names in double braces are placeholders for the documents' text.

```xml
<documents>
  <document index="1">
    <source>annual_report_2023.pdf</source>
    <document_content>
      {{ANNUAL_REPORT}}
    </document_content>
  </document>
  <document index="2">
    <source>competitor_analysis_q2.xlsx</source>
    <document_content>
      {{COMPETITOR_ANALYSIS}}
    </document_content>
  </document>
</documents>

Analyze the annual report and competitor analysis. Identify strategic advantages and recommend Q3 focus areas.
```